**I'm fairly new to this. I sent the same prompts to Claude Sonnet 5 that I'd been using before, and the token counts went up noticeably. Did I break something?**

Nothing is broken. A tokenizer is the component that splits text into the tokens a model counts, and Claude Sonnet 5 (`claude-sonnet-5`) uses a new one. It produces approximately 30% more tokens for identical text. Treat 30% as a rough guide only, since the real increase varies with your content and the shape of your workload. If you have cost estimates or length limits based on your earlier token counts, recompute them from the counts you see on Claude Sonnet 5.